Painters and ceramicists in a converted mill often rent out their studios while away on residencies. The building's booking site wants each sublease agreement boiled down, and its developer is staring at an empty file, unsure which points a sublease summary should cover.

Claude needs to be told which details to pull, because no one summary is the correct one. This Python list is a worked example for subleases:

```python
details_to_extract = [
    "Parties involved (sublessor, sublessee, and original lessor)",
    "Property details (address, description, and permitted use)",
    "Term and rent (start date, end date, monthly rent, and security deposit)",
    "Responsibilities (utilities, maintenance, and repairs)",
    "Consent and notices (landlord's consent, and notice requirements)",
    "Special provisions (furniture, parking, and subletting restrictions)",
]
```

Each of the six strings names a topic and spells out its sub-points in parentheses. For the mill, permitted use and the landlord's consent are the items artists ask about most, and both are covered.